A per-agent stop control in a monitoring interface should halt only the thread whose button was clicked and let the rest of the multiagent Claude Managed Agents session keep working. A plain interrupt is too broad for that job, because it reaches all non-archived threads, the primary as well. The narrow version is a `user.interrupt` event sent with the chosen thread's `session_thread_id`.